**Cyera and the Data-Layer Approach to Agent Security**

Cyera appears on the Claude Marketplace in the category of AI Security Platform, marked as powered by Claude. Its tagline there reads: "Trust everything your AI can see and do. Secure your agents from the data layer up." The second sentence places the starting point of the company's approach in the data that an agent handles.

The company describes its larger aim in the same listing, where it says it is building "the trust layer powering enterprise AI transformation." Teams use that layer, by Cyera's account, for two purposes. One is to control exactly what data their AI can reach, and the other is to govern what happens next.

The product named in the listing is Cyera Agent Guardian. Cyera says that Agent Guardian sets up an active control layer across Claude environments. It is described as covering data in three states: at rest, in motion and in use. At every interaction point, Cyera claims, the product supplies continuous visibility, governance and control.

Classification ties the product back to the tagline. Under the heading "Govern with High-Precision Data Context," Cyera says that customers can anchor Agent Guardian in the data itself, drawing on classification that the company calls "industry-leading." The stated purpose is to keep autonomous systems operating strictly within their authorized business boundaries. That adjective is Cyera's own description of its classification.